### `structuredPatch` and `originalFile` in `Write` output (Python Agent SDK)

`structuredPatch` is a list of diff hunks in the output of the Python Agent SDK's file-writing tool, `Write`. Each hunk has `oldStart`, `oldLines`, `newStart`, `newLines` and `lines`. The list is empty in three cases: the file is new, nothing changed, or Claude Code skipped the diff. `originalFile` holds the file's previous content, and it is `None` for a new file or when that content was too large to include.

```python
# Excerpt of the Write output
{
    "structuredPatch": [
        {
            "oldStart": int,
            "oldLines": int,
            "newStart": int,
            "newLines": int,
            "lines": list[str],
        }
    ],
    "originalFile": str | None,
}
```